**Archiving a vault credential in the Claude API is its own call, separate from deleting it, correct?**

Correct. The beta Claude API for vaults gives archiving and deleting two different endpoints. To archive a credential, you send a `POST` request to the credential's path with `/archive` appended. To delete one, you send a `DELETE` request to the credential's path with no suffix.

```
POST   /v1/vaults/{vault_id}/credentials/{credential_id}/archive
DELETE /v1/vaults/{vault_id}/credentials/{credential_id}
```

Both requests name the vault with `{vault_id}` and the credential with `{credential_id}`. The archive endpoint differs from the delete endpoint in two ways: it uses `POST` as its method, and its path ends in `/archive`.